**Accepted values of `workspace_role`**

On the Claude API's Update Service Account Workspace Member endpoint, the `workspace_role` body parameter sets a service account's new role in a workspace. The parameter has the type `NoBillingWorkspaceRole` and accepts exactly four string values:

- `"workspace_admin"`
- `"workspace_developer"`
- `"workspace_restricted_developer"`
- `"workspace_user"`

Whichever of the four is sent takes the place of the role that the service account held in that workspace before the call.